An integration that adds, edits and removes content in the Zoom Rooms background image library deals with three different OAuth scopes, according to the granular scopes reference in the Zoom plugin from anthropics/knowledge-work-plugins. To delete, it uses `zoom_rooms:delete:background_library_content:admin`. To update, it uses `zoom_rooms:update:background_library_content:admin`. To add new content, the listed scope is `zoom_rooms:write:background_library_content:admin`.